A hospice provider's engineer is ready to build a care-summary tool on the Claude API, but the company will sign only a contract that it has negotiated. She keeps looking through the Claude Console's privacy page for somewhere to submit altered terms.

The Console path uses Anthropic's standard Business Associate Agreement (BAA), which eligible organizations download and accept to enable HIPAA readiness, the arrangement for handling protected health information (PHI). An organization that requires a negotiated or custom BAA takes the other path: contact the Anthropic sales team at `claude.com/contact-sales`. Anthropic then executes the BAA and enables HIPAA readiness for the organization.

HIPAA readiness is enforced at the organization level, so general-purpose API work belongs in a separate organization. The signed BAA is the official source of truth for which features are covered, and she should check it before sending PHI through any feature.